**What `results_url` looks like**

`results_url`, in the example response of the Claude API's Retrieve a Message Batch endpoint (beta reference), consists of the batch's own URL with `/results` added at the end. For the batch with ID `msgbatch_013Zva2CMHLNnXjNJJKqJ2EF`, the field reads as follows, and a request to that address accesses the batch's results.

```json
{
  "results_url": "https://api.anthropic.com/v1/messages/batches/msgbatch_013Zva2CMHLNnXjNJJKqJ2EF/results"
}
```